Lena, a training coordinator, wants a small file for her move to a new laptop and is tempted to take only recent work. One of her onboarding decks, though, was made in a session five months ago.

In Claude Desktop on third-party (3P), once an administrator has turned on export and import, she goes to **Settings > Import & export** on the old laptop and clicks **Export…**. The dialog asks how far back to include sessions: Last 30 days, Last 90 days or Everything. A design or slide deck made in a session that is left out stays behind, so Lena selects Everything and clicks **Export**. Moving decks also needs Claude Desktop 18.19841.0 or later on both devices.

She chooses where to save the zip file and reads the last screen, which lists what the export left out. The file isn't encrypted, so she keeps it private.